# When security software guards `~/.aws` on an SSH host

Security software that keeps Claude Code out of `~/.aws` conflicts with host-profile sign-in for Claude Desktop SSH remote sessions on Amazon Bedrock (Claude Desktop 7.37095.0 or later, Linux or macOS host). Two options exist, both settled with the security team: an exception, or a different folder for the AWS files. The reason is a requirement on the process that signs in. Claude Code runs under the user's account on the host and needs to read those files.